`{"name": "bash", "permission_policy": {"type": "always_ask"}}` is a per-tool override for `agent_toolset_20260401`, the built-in toolset of Claude Managed Agents. Placed in the `configs` array, it replaces the toolset's default policy for `bash` alone, so each shell command waits for approval. The other tools continue under `default_config`, here `auto`, where the server evaluates each call.

```json
{
  "type": "agent_toolset_20260401",
  "default_config": { "enabled": true, "permission_policy": { "type": "auto" } },
  "configs": [
    { "name": "bash", "permission_policy": { "type": "always_ask" } }
  ]
}
```